A developer advocate passes along notes to the sales team about what customers are doing in the company's user community. One person wrote something new, another left a thumbs-up on someone else's message, and a third opened a fresh discussion asking for help. She is unsure how to label them.

The Common Room plugin's signals guide, a reference file in its account-research skill, files these under community signals, the 2nd-party category. A new community post shows someone actively engaged who has a question or idea. A reply or reaction to a post shows community participation. A newly started forum thread shows someone seeking help or sharing feedback, and the guide adds that this person can be engaged directly. Of her three examples, the thread starter is the one the guide explicitly marks for direct engagement.